Ines, new to her team's Go codebase, passes the same collection ID to every call that touches a Bedrock agent's saved notes. The code compiles, because each ID is a plain string, but a reviewer marks five of her eight calls as wrong.

In the Anthropic Go SDK's beta services under `client.Beta.Bedrock.MemoryStores`, the string after `ctx` depends on the method. A memory store holds memories, and memories have versions, each with its own kind of ID:

- `memoryStoreID`: `Memories.New`, `Memories.List` and `MemoryVersions.List`.
- `memoryID`: `Memories.Get`, `Memories.Update` and `Memories.Delete`.
- `memoryVersionID`: `MemoryVersions.Get` and `MemoryVersions.Redact`.

```go
stores := client.Beta.Bedrock.MemoryStores
page, err := stores.Memories.List(ctx, memoryStoreID, listParams)
memory, err := stores.Memories.Get(ctx, memoryID, getParams)
version, err := stores.MemoryVersions.Get(ctx, memoryVersionID, versionParams)
```

Creating and listing take the store's ID, and methods aimed at one existing item take that item's ID.